The managing partner of a regional advisory firm notices that her advisors' pitch documents range from three pages to thirty. She would like a common outline with a length for each part.

Anthropic's investment-proposal skill, in the meeting-prep-agent plugin of the anthropics/financial-services repository, offers one. Its second step structures a proposal in six sections, each with a page count:

1. About Our Firm (1 page)
2. Understanding Your Needs (1 page)
3. Proposed Investment Strategy (2-3 pages)
4. Expected Outcomes (1-2 pages)
5. Fee Structure (1 page)
6. Getting Started (1 page)

The strategy section gets the most room, and Expected Outcomes is the only other section allowed more than one page. The remaining four are held to a single page each, which gives her a fixed standard to hand to the team.